**We'd like to try Enterprise Frontier Safeguards in one linked Console org. Can we flip the Compliance API back off afterward, and does the rest of the company notice?**

You can't switch it off yourself. When a linked Claude Console organization (a workload organization under a Claude Enterprise parent organization) accepts the Enterprise Frontier Safeguards (EFS) and Enterprise Data Controls terms, the Compliance API turns on and starts recording that organization's activity.

The change doesn't spread to the parent organization or to the other organizations under it. One later event matters, though: if the parent turns on the Compliance API, a key for the parent organization can read your organization's activities, including those recorded earlier. To ask about turning it off, contact your Anthropic account team or Anthropic support.